**What exactly is a `RequestOption`? The type keeps turning up while I read Go code that calls Claude.**

It is a closure that mutates a `RequestConfig`. The Anthropic Go SDK follows the functional options pattern: each function in the `option` package hands back one of these closures, and you pass it either to `anthropic.NewClient()` or to one call. On the client, `option.WithHeader` adds its header to every request; the same option on a single call overrides the value for that call.

```go
client := anthropic.NewClient(
	option.WithHeader("X-Some-Header", "custom_header_info"),
)

message, err := client.Messages.New(context.TODO(), anthropic.MessageNewParams{
	MaxTokens: 1024,
	Messages: []anthropic.MessageParam{
		anthropic.NewUserMessage(anthropic.NewTextBlock("Define a closure.")),
	},
	Model: anthropic.ModelClaudeOpus5_6,
}, option.WithHeader("X-Some-Header", "some_other_custom_header_info"))
```

This request carries `some_other_custom_header_info`, while other requests from `client` carry `custom_header_info`.